A biostatistician reviewing a draft finds only one line about who monitors safety, "a committee will review the data", and she suspects it is too thin. The FDA/NIH clinical protocol template in the clinical-trial-protocol skill of Anthropic's anthropics/healthcare repository confirms this in Section 10.1.6, "Safety Oversight".

The protocol should clearly identify the type of safety oversight, along with any known responsibilities for overseeing safety and data integrity in the study. It should describe the composition of the Safety Monitoring Committee (SMC) or Data Safety Monitoring Board (DSMB), the frequency of interim data review, the final data analysis and the method of reviews. A separate DSMB Charter provides further detail on DSMB membership, responsibilities and administration. She asks the author to add those items to the protocol and to put the further board detail in the charter.